During a code review, Gabriel notices that his team's tool runner executes every request the agent makes the moment it appears, including ones that a supervisor was meant to approve first.

The team uses Managed Agents (beta) on the Claude API with a `self_hosted` environment. There, sandbox-routed agent-toolset tools are executed by the client, which reports back with a `user.tool_result` event. The client must check before acting: run a call only if its `evaluated_permission` is `allow`, or after a `user.tool_confirmation` allows it.

Gabriel adds a gate in Python. Here `call` is the parsed `agent.tool_use` event, and `approved_ids` is his own set of call ids that a confirmation has allowed:

```python
def may_run(call, approved_ids):
    return (call.get("evaluated_permission") == "allow"
            or call["id"] in approved_ids)
```

Any call for which this returns `False` is not executed.